Suppose Claude, using the computer use toolset (`computer_toolset_20260801`), returns `left_click` and then `type` in one response and stops there. Answering with text alone leaves it without the new screen state until it asks on a later turn, which costs one more API exchange. There are two remedies. One is to prompt Claude to finish every such batch with `screenshot`. The other needs no prompting: the application captures the screen itself and adds it as an extra `image` block in the `content` of the batch's last `tool_result`, here the one answering `type`.

```json
"content": [
  { "type": "text", "text": "OK" },
  { "type": "image", "source": { "type": "base64", "media_type": "image/png", "data": "iVBORw0KGgo..." } }
]
```